Most results in your Claude API message batch came back normally, but three didn't, and those three are the ones your code flagged for a customer to pay. That pattern is expected. Batches can't charge a customer through Linked billing, the beta feature of Claude Platform OAuth, so each flagged request is refused individually while the others are processed as usual. You can recognize a refused request by its result, which is `errored` and carries an `invalid_request_error`.